**Checking before I close anything in the employment-legal plugin: closing archives the files and never deletes them, and retention stays my responsibility?**

Yes. The matter-workspace skill of the employment-legal plugin, in Anthropic's claude-for-legal repository, does not enforce retention. Running `/employment-legal:matter-workspace close <slug>` archives the matter by moving its folder from `matters/<slug>/` to `matters/_archived/<slug>/`, and it does not delete it. Closed matters remain readable there for retention and conflicts purposes, although they are no longer active. The skill lists retention policy as out of its scope, so it sets no rule for how long an archived matter is kept.